**I assumed `anthropic-version` was mandatory everywhere. Do I have to send it when deleting a workspace member?**

Not on this endpoint. For the Claude API's Delete Workspace Member call (`DELETE /v1/organizations/workspaces/{workspace_id}/members/{user_id}`), which removes a user from a workspace, `anthropic-version` is defined as an optional string header. If you do include it, Anthropic's own example request uses the value `2026-10-21`:

```bash
curl https://api.anthropic.com/v1/organizations/workspaces/$WORKSPACE_ID/members/$USER_ID \
    -X DELETE \
    -H 'anthropic-version: 2026-10-21' \
    -H "Authorization: Bearer $ANTHROPIC_API_KEY"
```

In that command the version header is the line `-H 'anthropic-version: 2026-10-21'`. The `Authorization` line is a separate header that carries your API key.